Checking which hosts and methods a single Claude Tag rule covers takes two identifiers: the domain entry's own ID and the ID of the Bundle that holds it. In Python the entry ID comes first without a keyword, and the Bundle ID follows as `bundle_id`. The call is `retrieve` on `client.beta.organization.claude_tag.bundles.domains`, offered to Claude Enterprise organizations in the beta Claude Tag API.

```python
client = anthropic.Anthropic()

domain = client.beta.organization.claude_tag.bundles.domains.retrieve(
    "apr_01Tk7mWb4XcQ9dF2yLs8Vn3e",
    bundle_id="capp_011CZkZjLP1cWxj5EtMmdgbq",
)

print(domain.match.hosts, domain.match.methods)
```